`<plugin-name>--v<version>` is the format of a release tag for a Claude Code plugin, the git tag that version constraints from dependent plugins resolve against. For example:

```text
secrets-vault--v2.1.0
```

The `<version>` part matches the `version` field of `plugin.json` at the tagged commit. Starting the tag with the plugin's name allows a single marketplace repository to host several plugins, each with an independent version history.